**Code review comment on a login handler:** "We only read the claims out of the Sign in with Claude ID token, so why bother with the signature? Or if we do check it, can we drop the claim checks?"

**Reply:** Keep both, in that order. Anthropic signs every ID token issued by a sign-in with Claude, and that signature is how your app confirms that the token is real and came from Anthropic. Verify it first, through your library or by hand. A passing signature doesn't finish the job: once it verifies, go on to check the ID token's claims. Note that the feature is a Beta Service, and its endpoints, parameters and behavior can change during the beta.